**Worked example: one developer's membership in a workspace**

A team lead on Claude Platform wants to add a colleague to a workspace, promote them later, and eventually remove them. A workspace is a division of the organization with its own members and resources. The Admin API handles all three membership steps, alongside creating, listing and archiving workspaces, because workspaces and organization members are administered at the organization level.

The lead authenticates with an access token that has the `org:admin` scope. Before running anything, they unset `ANTHROPIC_API_KEY` and set `ANTHROPIC_AUTH_TOKEN` to the token. The unsetting matters, since the Anthropic SDK sends the API key whenever it finds both variables, and the `ant` CLI behaves the same way.

On day one, the colleague joins as a developer. In the Python SDK, `add` takes the workspace ID positionally:

```python
import anthropic

client = anthropic.Anthropic()

member = client.organization.workspaces.members.add(
    "wrkspc_01JwQvzr7rXLA5AGx3HKfFUJ",
    user_id="user_01WxYzAbCdEfGhJkMnPqRsTu",
    workspace_role="workspace_developer",
)
print(member.user_id, member.workspace_role)
```

Some months later comes the promotion. Here the arguments change places, with the user ID first and `workspace_id` as a keyword:

```python
member = client.organization.workspaces.members.update(
    "user_01WxYzAbCdEfGhJkMnPqRsTu",
    workspace_id="wrkspc_01JwQvzr7rXLA5AGx3HKfFUJ",
    workspace_role="workspace_admin",
)
print(member.workspace_role)
```

When the colleague moves to another project, `remove` follows the same shape as `update`, without a role:

```python
removed_member = client.organization.workspaces.members.remove(
    "user_01WxYzAbCdEfGhJkMnPqRsTu",
    workspace_id="wrkspc_01JwQvzr7rXLA5AGx3HKfFUJ",
)
print(removed_member.user_id)
```